Project endpoints in the Canopy build plan, a JIRA-like app specification in the archived repository anthropics/riv2025-long-horizon-coding-agent-demo, number five. They sit in the endpoint map `shared/src/endpoints.ts`, which ties routes to Zod schemas. Creating and listing use `/projects`, while reading, updating and deleting one project use `/projects/:id`. The list takes `PaginationSchema` as its query and returns an array of `ProjectSchema`.

```typescript
createProject: { method: 'POST', path: '/projects', body: CreateProjectSchema, response: ProjectSchema },
listProjects: { method: 'GET', path: '/projects', query: PaginationSchema, response: z.array(ProjectSchema) },
getProject: { method: 'GET', path: '/projects/:id', response: ProjectSchema },
updateProject: { method: 'PUT', path: '/projects/:id', body: UpdateProjectSchema, response: ProjectSchema },
deleteProject: { method: 'DELETE', path: '/projects/:id', response: z.object({ success: z.boolean() }) },
```